**Q: In the Python Streamlit version of the Claude support bot, where do the task instructions go? I assumed the chat history started empty.**

It doesn't start empty. On first load, Anthropic's customer support example checks whether Streamlit's session state already holds messages. If not, it creates two: a user turn carrying `TASK_SPECIFIC_INSTRUCTIONS` (imported from the app's `config` module) and a brief assistant reply, "Understood". The session state is then handed to `ChatBot`, the class that wraps the Anthropic Python SDK:

```python
import streamlit as st
from chatbot import ChatBot
from config import TASK_SPECIFIC_INSTRUCTIONS

if "messages" not in st.session_state:
    st.session_state.messages = [
        {"role": "user", "content": TASK_SPECIFIC_INSTRUCTIONS},
        {"role": "assistant", "content": "Understood"},
    ]

chatbot = ChatBot(st.session_state)
```

The `if` check means the seeding happens only when no `messages` entry exists yet.